claude.ai/admin-settings/claude-tag is the page where Claude Tag, the @Claude that lives in Slack channels, is set up for an organization. Completing setup there requires the Owner role in the Claude organization. A person with the Admin role can view the setup but cannot complete it. Anthropic's On-Call Kit points this out in TAG-SETUP.md so that teams send their request to an Owner.